**Practice problems: MCP tunnels in Claude Enterprise**

**1.** A route named `search` points to an MCP server whose path is `/mcp`. The tunnel's page shows the domain `abc123.tunnel.anthropic.com`. What is the claude.ai custom connector URL?

*Answer:* `https://search.abc123.tunnel.anthropic.com/mcp`. The route name is the first hostname label, the tunnel domain follows, and the server's path comes last.

**2.** On a Docker Compose install, this command prints `relay authenticated` lines and one `at capacity` line. Is that the healthy output?

```bash
docker compose logs tunnel-client | grep -E "relay authenticated|at capacity"
```

*Answer:* No. A healthy install shows `relay authenticated` lines that list its route names, and no `at capacity` line.

**3.** A server's OAuth authorization server has a source-IP allowlist that blocks Anthropic. It has a route on the tunnel, but no split metadata. Do the standard connector steps apply?

*Answer:* No, the Tunnel OAuth configuration is set in their place. With no route at all, you would set up OAuth sign-in instead. With a route and split metadata, the standard steps apply once `authorization_servers` in the MCP server's `/.well-known/oauth-protected-resource` lists the route's hostname. If it is missing, edit the document, or sign-in can fail. An authorization server inside your network has the same three cases.

**4.** After a setup token is revoked, you print certificate authority (CA) fingerprints for a Helm install, a Docker Compose install and a host added to that Compose install. The network has a forward proxy. Where does each fingerprint come from?

*Answer:* Use the Helm install's own name and cluster context, and the Compose install's own deployment directory. The added host uses its first host's CA. The forward proxy's CA isn't expected in the comparison with **Certificates** on the tunnel's page.